**Q: Before I run anything: what does Anthropic's Helm chart for MCP tunnels put on my Kubernetes cluster? Several services to babysit?**

The tunnel stack arrives as one Kubernetes Deployment. The Anthropic Helm chart for MCP tunnels (a Claude Platform feature in research preview) installs that single Deployment and attaches it to your tunnel.

The tunnel can come from either of two places. The chart's setup hook can create one for you during install, which is available when you use programmatic access to the Tunnels API. Alternatively, you create a tunnel in the Claude Console beforehand and have the chart attach to it.